# Decision Guide: Which Optional Argument Does a Memory Listing Need?

The `anthropic_beta_bedrock_memories` data source, part of the Anthropic Terraform provider, lists memories from a memory store and returns them in the read-only `items` list. Beyond the store's ID, it offers five optional arguments, namely `betas`, `depth`, `max_items`, `path_prefix` and `view`. The questions below show when to set each one.

**Is the text of each memory needed?** If so, set `view = "full"` and expect pages of no more than 20 items. Otherwise keep the default, `basic`, under which `content` is `null`. No other values are available.

**Is only one part of the store relevant?** Then supply `path_prefix`, for example `/notes/`. Because this value travels in request URLs, it must not carry secrets or personally identifiable information.

**Should the listing stop at the first level?** Passing `depth = 1` returns just the direct children of the prefix and gathers anything deeper into `memory_prefix` items. When every memory below the prefix is wanted, leave `depth` at its default of `0`.

**Should the number of results be capped?** Give `max_items` a number to set the maximum fetched.

**Are extra beta header values needed?** List them as strings in `betas`, and they are sent in the `anthropic-beta` header. There is no need to list `managed-agents-2026-04-01`, since it is always sent, and the provider's own `betas` are sent alongside the values given here.